**Code review: a dependency on internals of the Anthropic Python SDK**

*Change under review.* The pull request imports a helper from deep inside the `anthropic` package, the Python SDK for the Claude API. The helper can be imported, but it is neither documented nor intended for outside use. The author's note says: "It's public, and we only accept minor upgrades, so SemVer protects us."

*Reviewer comments.*

**1. The SemVer argument doesn't cover this import.** Semantic Versioning (SemVer) is the convention that holds breaking changes for major releases. The Python SDK follows it in general, with stated exceptions that may ship in minor versions. One exception describes this case exactly: library internals that are technically public but not intended or documented for external use. The helper could change in a minor release and break our code with no major version bump. Please rewrite this against the documented interface.

**2. Expect occasional type-check failures after minor upgrades.** A second exception is a change that affects only static types and doesn't break runtime behavior. If our type checker complains after a minor bump of `anthropic`, that is within the SDK's versioning policy. Let's run the type checker on upgrade pull requests so such changes surface there.

**3. Documented usage lowers the risk without removing it.** The third exception is a backward-incompatible change that isn't expected to impact the vast majority of users in practice. If we use the SDK in an unusual way, we could be among the few affected, so the test suite should run on minor upgrades too.

*Verdict.* Changes requested: drop the internal import.